A Slack channel can exist in a workspace and still be absent from a Claude Tag audit, even after every page of results has been read. The cause is setup: a channel is included in Claude Tag API lists only if it is set up. Anyone counting audit coverage should read the output of List Slack Channels as the set-up channels, not as the workspace's full channel roster. This applies to the beta API available solely to Claude Enterprise organizations.